Priya maintains a help bot that answers from her company's manuals, and each week she reads sample replies by hand to decide whether they are right. The end-to-end evaluation in the Claude Cookbook guide "Retrieval augmented generation" (published July 2, 2024) automates that check. An LLM judge, meaning a second model acting as grader, compares each Generated Answer from the pipeline with a reference Correct Answer across 100 questions. In the recorded run, Claude 3 Haiku generated the answers and Claude 3.5 Sonnet judged them. Each verdict came back as XML in this form:

```xml
<content>
<explanation>...</explanation>
<is_correct>true</is_correct>
</content>
```

The `is_correct` tag holds `true` or `false`, and `explanation` holds the judge's reasoning. Priya can write reference answers for her own questions, tally the verdicts into an accuracy figure, and read the explanations of the failures. Absolute scores will differ on current models.